Making trust management faster, more transparent, and accessible to technical and non-technical stakeholders alike is the outcome claimed by one entry in the Powered by Claude directory on claude.com. The entry ties that outcome to direct queries of audits, controls, and evidence, along with automated reporting and accelerated audits. These capabilities come from Vanta's Model Context Protocol integration with Claude.